**Web search works on Google managed Claude, so I take it web fetch and the other server-side tools do too?**

That doesn't follow. The web search tool is supported on Claude Models on Google Cloud (Google managed), but web fetch isn't. The unsupported tool and agent features fall into three groups:

- **Server-side tools:** code execution, web fetch, and advisor
- **Agent infrastructure:** Agent Skills, MCP connector, and programmatic tool calling
- **Claude Managed Agents**

Tool use itself is supported. Besides web search, the supported tools include the bash, browser use, computer use, memory, and text editor tools. Compare each tool your agent depends on with these lists before you build on this offering.